The `location /my-app/rtms-socket` block is the nginx WebSocket proxy shown in the RTMS quickstart of the Zoom plugin, which lives in Anthropic's knowledge-work-plugins repository. It takes requests for the prefixed path and forwards them to `/rtms-socket` on port 3000 of the backend that runs the Zoom Realtime Media Streams (RTMS) app. Both `YOUR_RTMS_BACKEND_HOST` and `/my-app` are placeholders to replace with the real host and prefix.

```nginx
location /my-app/rtms-socket {
    proxy_pass http://YOUR_RTMS_BACKEND_HOST:3000/rtms-socket;
    proxy_http_version 1.1;
    proxy_set_header Upgrade $http_upgrade;
    proxy_set_header Connection "upgrade";
}
```